`reconnectMcpServer(serverName)` and `toggleMcpServer(serverName, enabled)` are `Query` methods in the TypeScript Agent SDK that act on an MCP server by name. The first reconnects it; the second enables or disables it, and disabling disconnects the server and removes its tools. If the name also matches an entry in a settings file such as `.mcp.json` or `~/.claude.json`, both methods target the server configured through `mcpServers` or `setMcpServers()`, not the settings-file entry. That resolution order requires Claude Code v2.1.257 or later.

```typescript
reconnectMcpServer(serverName: string): Promise<void>;
toggleMcpServer(serverName: string, enabled: boolean): Promise<void>;
```